The component named steadybit belongs to the Steadybit plugin in the Claude marketplace. As the listing describes it, the component uses the Steadybit MCP server for four tasks: exploring a system under test, assessing service reliability, designing and running chaos experiments, and explaining experiment runs. The order of tool calls is among the topics that it covers.